**Q: My manager heard Claude had a "2.5x faster" mode that anyone could flip on for free back in February 2026. True?**

The figure is real, but the rest is off. Fast mode launched on February 7, 2026 and provided significantly faster output token generation, up to 2.5x as fast, so 2.5x is the upper end and not a constant. It was not free: fast mode came at premium pricing. It was not open to everyone either, because it shipped as a research preview with access at launch through a waitlist. The launch covered one model, Claude Opus 4.6. On the Claude API, the feature is set through the `speed` parameter.